Per-request errors are not a dependable way to detect a server's protocol version when a Model Context Protocol (MCP) client connects over STDIO. This matters to a client that can speak both a legacy version, where `initialize` is required, and a newer stateless version, where it is not. To choose between them, such a client SHOULD begin with a probe, and the RPC for that probe is `server/discover`. The recommendation comes from SEP-2575, "Make MCP Stateless", created on 2025-06-18 and kept as a historical record with Final status.